**Getting a personal Claude plugin without writing files**

Not everyone who wants a Claude plugin wants to author JSON and Markdown by hand. Plugins package skills, MCP connectors, commands, and agents so they can be added together, and building one manually means laying out a folder with a manifest and component directories. For a plugin intended only for your own use, a conversation can produce it in place of that file work. The option that does this is called "Create a plugin with Claude".